"My token has the right scope and I'm an admin, so what else is missing?" writes an engineer at a used-piano marketplace. Her call to tell Anthropic about the company's S3 bucket goes through authentication, then fails with a message naming a team at Anthropic.

She has run into the approval requirement for customer-owned storage in Enterprise Frontier Safeguards (EFS, in beta), the feature that stores a workspace's Sealed Safety Data in a bucket in your own cloud account. An organization can be able to make External Storage requests to the Admin API and still lack Anthropic's approval to use customer-owned storage. In that state, registering a bucket fails, and the response says to contact your Anthropic account team.

Her next step is to reach that account team. This failure is separate from the `organization_not_eligible` error code, which means customer-owned storage isn't available to the organization.